**Aren't XML tags only for organizing the input?**

*I've always thought tags in a Claude prompt were just for separating documents from instructions. A coworker claims they can shape the reply's style too. Is that real?*

Your coworker is right. Besides structuring a prompt, a tag can serve as an XML format indicator: you choose a tag name that describes the style you're after and ask Claude to write inside it. This counts among the particularly effective ways to control response format. For flowing prose, the instruction looks like this:

```text
Write the prose sections of your response in <smoothly_flowing_prose_paragraphs> tags.
```

The name `smoothly_flowing_prose_paragraphs` itself spells out the kind of writing expected between the tags, so the tag carries the formatting request along with marking where that text goes.